A translation service sends one source document into an agent session and expects one translated document back. Its collection code finds two entries, and one of them is the customer's original.

With Claude Managed Agents (beta), the Files API list filtered by `scope_id` (the session's ID) covers more than outputs. It also holds the files that were mounted as inputs through the session's `resources`. Code that collects outputs should check each entry's `downloadable` field and skip entries where it is false. In the TypeScript SDK:

```ts
for await (const f of client.beta.files.list({
  scope_id: session.id,
  betas: ["managed-agents-2026-04-01"],
})) {
  if (!f.downloadable) continue; // skips the mounted inputs
  const resp = await client.beta.files.download(f.id);
  const translation = await resp.text();
}
```

With that check, the loop passes over the original and downloads the translation that the agent wrote to `/mnt/session/outputs/`.